Leaving a value empty in a Claude Desktop managed profile doesn't hand the setting back to other sources, and neither does an unreadable value: version 18.19841.0 or later still ignores outside values for that key and for the keys tied to it. A tied key that the profile omits falls back to its default unless an administrator adds it. For example, a profile with `egressProxyUrl` leaves `relaunchEnforcementHours` at its default, and adding `relaunchEnforcementHours` then pulls in `configRecheckIntervalMinutes`. These tied keys are called related keys.